**We keep rewriting our pitch from scratch for every campaign. Can the Lusha plugin for Claude capture our positioning once so we can reuse it?**

Yes, the plugin's `outreach-research` component builds what Lusha's Claude marketplace listing calls a reusable outreach positioning brief. The brief covers four questions: what your company sells, which personas it sells to, what proof supports the pitch, and which competitors it is up against. The component is used when you ask to build such a brief, and also when you ask to review or update one. Another component of the same plugin, `outreach-sequence`, then takes that brief as an input when drafting outreach.